**Which block slipped through?**

A request to Claude Sonnet 5.5 succeeded even though an earlier message had been edited, so thinking that failed the prefix check went to the model. If the request sent the beta header `thinking-binding-controls-2026-08-01` and left `prefix_mismatch_behavior` unset, the Claude API names each such block in a separate entry:

```json
{
  "input_transformations": [
    {
      "type": "thinking_mismatch_allowed",
      "path": "messages.1.content.0",
      "reason": "prefix_binding_mismatch"
    }
  ]
}
```

Here `path` is `"messages.1.content.0"` and `reason` is `"prefix_binding_mismatch"`. The entry type to search logs for is `thinking_mismatch_allowed`.